Ravi, counsel at a logistics company, keeps tearing apart the research drafts he gets from Claude. The content is useful, but the conclusion sits at the bottom, the unresolved points are scattered, and he rebuilds the whole document before sending it on.

The fix is to dictate the structure in his Claude Cowork prompt. Ravi lists the parts he wants: "draft a research memo: question presented, short answer, the discussion grouped by authority, and a list of open issues." That sequence is the format readers of a legal memo expect, so the draft arrives as something he can edit and doesn't have to rewrite. The same prompt should also name the research source ("via Thomson Reuters") and ask Claude to cite every proposition to the source it relied on.